**Sending `thinking` and `redacted_thinking` blocks back with a tool result**

The `thinking` and `redacted_thinking` blocks in a Claude API assistant message hold the reasoning that led to a tool call. When an application returns the tool result, it sends that assistant message whole and unchanged, keeping each of these blocks in its original order. Supported models, including Claude Opus 5.5 and Claude Sonnet 5.5, continue the same response after the result, so they need that earlier reasoning. Applications that use the tool runner don't have to handle this step, because it sends the blocks back for them.